Claude Academy's tutorial "Building AI-fluent organizations" explains how the framing of an AI rollout changes the way people respond to it. A rollout centered on what people don't know yet makes them cautious. One that builds on what they already do well, and applies those strengths to new tools, leads them to experiment and explore. The tutorial also reports that professional excellence topped the list when Anthropic asked people what they hoped for with AI.